**Review of a script for EFS bucket setup through the Admin API (Python and Rust SDKs)**

A developer submitted a script to set up Google Cloud customer-owned storage for Enterprise Frontier Safeguards (EFS, beta on Claude Platform). It registers the bucket with the Python SDK, which creates an External Storage, Anthropic's record of the bucket:

```python
client = anthropic.Anthropic()

storage = client.beta.organization.external_storage.create(
    display_name="Claude retention",
    provider_config={
        "type": "gcp",
        "project_number": "123456789012",
        "bucket_name": "acme-claude-retention",
        "region": "us-east5",
    },
)
```

**Comment 1: the bucket doesn't exist yet.** Registration creates nothing in Google Cloud. The Admin API route has four parts: register, download the Terraform file, apply it, and activate the bucket with the API. The file still comes from the Claude Console, so the plan needs that step. For comparison, the Console-only route is download, apply, and test.

**Comment 2: say what the apply builds.** `customer-bucket-setup-gcs.tf` makes the bucket, the `HSM` Cloud KMS key that encrypts it, custom roles, and grants to Anthropic's accounts. It also readies the bucket for Transcripts and Safety Cases.

**Comment 3: report the error code.** When the API refuses a request, the Python SDK call fails with an error whose text contains the full response body. Find `error.details.error_code` in that text.

**Comment 4: the planned Rust port differs.** A Rust SDK error's text lacks the response body, so searching it won't work. Call `error_code()` on the API error.